**Q: My manager will want to verify anything I bring her from an AI tool. I heard Civic IQ's results point back to the original documents. Is that true?**

According to Civic IQ's own listing in the Claude marketplace, yes. The listing states: "Results link to the source document, so every answer can be checked." Civic IQ is sales intelligence for companies selling to US state and local government, and it searches government data such as solicitations (RFPs, RFQs and bids) and projects discussed in public council and board meetings. Going by that statement, when you ask a question inside Claude and get results from Civic IQ, you or your manager can follow the link and compare the answer with the underlying document.